**Prereqs for calling the Claude Tag API? And is there a no-code route if we skip it?**

The organization has to be on Claude Enterprise, as the Claude Tag API isn't available to others. The API is also in beta, and its beta header is:

```text
experimental-claude-tag-2026-10-21
```

There is a route without code. An organization owner can change the same six settings (`enabled`, `instructions`, `model`, `environment_id`, `guest_policy` and `reply_mode`) in Claude Tag settings, found in claude.ai at **Organization settings > Claude Tag**, or directly at https://claude.ai/admin-settings/claude-tag. The owner is needed for one job regardless: the organization's Slack defaults are changed in claude.ai and not through the API.